**Q: I'm writing my first Claude Code plugin and I'd like each project to be able to tweak how it behaves. Where am I supposed to put those options?**

The plugin-settings skill in Anthropic's plugin-dev toolkit puts them in a file named after your plugin, at `.claude/plugin-name.local.md` in the project root. For a plugin called my-plugin, the path would be `.claude/my-plugin.local.md`. The file lives inside the project directory, so the configuration is per-project. It can hold settings that the user edits as well as state, and three kinds of plugin component read it: hooks, commands and agents. Structured values go in YAML frontmatter at the top of the file, and a markdown body follows.